A developer at a university library routed both the catalog's MCP server and the single sign-on server through an MCP tunnel for Claude Enterprise. She plans to put the tunnel address into every field of the connector form, including the page where librarians type their passwords.

That page is the **Authorization endpoint** field of the **Tunnel OAuth configuration**, the connector setting that holds the OAuth URLs, and it can't be under `tunnel.anthropic.com`. The member's browser loads this URL, and a tunnel hostname accepts connections only from Claude.

The right value is the `https://` sign-in URL with the same host and port that members' browsers use, such as `https://sso.example.corp/authorize`. It may be public, or it may sit on the corporate network, provided that the librarian's device is on that network during sign-in.